How close can an automated system come to a trained person when it writes up a call after the customer hangs up? A quality auditor at an insurance help desk asked this before recommending any tool. Anthropic's case study on SK Telecom (SKT) offers one data point. SKT uses Claude in Amazon Bedrock for post-call processing, meaning the routine work after a call: summarization, topic classification, to-do list generation, and sentiment analysis. According to the case study, response quality in that post-call processing was approximately 89% of that of human agents. The figure is approximate and expressed relative to the agents' own quality, so it shows the automated output near, but below, human level. SKT maintains human oversight of the results.